Grok Build and Datadog Agent Observability are two partner products listed in the Claude Marketplace. The Grok Build listing pitches it as a platform for building an "AI software factory." The Datadog Agent Observability listing says the product is for shipping and running production-grade AI agents across the entire app stack. Both descriptions are the listings' own claims.